**I'd like the workshop agent to see real calendars and dashboards, and maybe post to Slack. There are tools for all that already, right?**

Two of them come as mocks, and the Slack one depends on you. Among the tools that the Claude Agent SDK workshop suggests swapping first, `get_calendar` can be connected to the Google Calendar API or Microsoft Graph, and `query_metrics` can be connected to Datadog, Grafana or CloudWatch. Until you swap them, both read static JSON. The `send_slack_message` tool applies only if you added it yourself; in that case, connect it to the Slack Web API. For each one, replace the body of the Python `@tool` function with the real API call and keep its name, description and input schema the same.